Dreams requests return a `404` error on a self-hosted Claude Managed Agents server, and the remedy is to remove those calls from your client. Session outcomes are also missing, with a different error and a different remedy. Defining an outcome returns `400`; describe the task in a `user.message` event in its place. Both features are available on the hosted Claude Managed Agents service only.